The backend token service contract is the first item that the Zoom plugin's guide "Native Video SDK Multi-Platform Delivery" recommends standardizing. The contract covers `sessionName`, `userName`, and role/claims. The recommendation applies to a Zoom Video SDK product shipped on Android, iOS, macOS, and Unity, and it is step one of a four-step delivery model. The Zoom plugin is a partner-built Claude plugin in Anthropic's knowledge-work-plugins GitHub repository.